Two analysts, Amara and Jules, each have a pull request that seems to be hanging on some automated step. Amara keeps restarting things, and Jules keeps waiting. The title of the **Claude Approvals** check, the text beside its name, tells each of them which move is right.

In both cases Claude Approvals needs an answer from Code Review or from a classifier. The titles split into two groups:

* **Wait for the result:** **Waiting for Code Review**, **Waiting for repo/change_risk** and **Waiting for classifiers**.
* **Rerun the Claude Approvals check:** **A classifier had no result**, **A classifier has not run**, or a form with a name in place of "A classifier", as in **repo/change_risk has not run**.

Amara's title is **Waiting for Code Review**, so she only has to wait. Jules sees **repo/change_risk has not run**, so he should rerun the check.